Editor autocomplete shows nothing for agents at the top level of the client, which puzzles a contractor building a ski resort's snow-report assistant. He also has to hand a Go version to the resort's lift-operations team.

Claude Managed Agents is a beta feature, and all of its SDK resources sit under the `beta` namespace. Python and TypeScript reach them through `client.beta.*` and share method names. Go uses `client.Beta.*` with capitalized names, and two verbs change outright: `create` becomes `New` and `retrieve` becomes `Get`.

| Python / TypeScript | Go |
| --- | --- |
| `client.beta.agents.create` | `client.Beta.Agents.New` |
| `client.beta.environments.retrieve` | `client.Beta.Environments.Get` |
| `client.beta.vaults.list` | `client.Beta.Vaults.List` |

A few names need separate attention. Event streaming is `stream` in Python and TypeScript and `StreamEvents` in Go, and the deployment runs resource is `deployment_runs` in Python and `deploymentRuns` in TypeScript.